**An unexpected file called `nul`**

Windows users of Claude Code may come across a file named `nul` that they didn't create. A hook or a status line can leave that stray file behind. To get an explanation, run the `claude doctor` command: Claude Code version 2.1.359 (January 5, 2027) gave it a warning on Windows that describes where such a file came from.